**The smallest working Claude Messages API call in Python**

*Total beginner here. What do I pass to get Claude to say something back using the Python SDK?*

A basic Messages API request passes three arguments to `messages.create`: `model`, `max_tokens` and `messages`. This Python example sends a greeting to `claude-opus-5-6`:

```python
import anthropic

message = anthropic.Anthropic().messages.create(
    model="claude-opus-5-6",
    max_tokens=1024,
    messages=[{"role": "user", "content": "Hello, Claude"}],
)
print(message)
```

Here `model` names the Claude model to call, and `max_tokens` is set to 1024. The `messages` list holds the conversation, in this case a single entry with the role `user` and a plain string as its `content`. Printing `message` shows the whole response object.